**Q: We trace our services with OpenTelemetry. When a request handler calls the Claude Agent SDK for TypeScript, can the agent's spans show up inside that request's trace instead of floating separately?**

They can. Version 0.2.113 of the Claude Agent SDK for TypeScript added OpenTelemetry trace context propagation. The SDK does its work through a Claude Code CLI subprocess, and with this release the caller's active trace context is forwarded to that subprocess. As a result, the spans are parented under your distributed trace. What gets forwarded is the context that is active in the calling code, so make the SDK call from within the trace you want as the parent. If you run a release older than 0.2.113, upgrade to get this propagation.